Two costs are easy to overlook when a Claude API application tries tasks cheaply first and escalates the ones that fail. Whatever detects failure, whether tests, a checker or a validator, has its own price, and a task that fails takes twice the wall-clock time because it runs again. Both belong in the calculation. The reason to accept them is lower spend; any slight gain in pass rate is not the goal. These rules govern re-running failures at higher effort, where `output_config.effort` starts low and rises only for retries, on models supporting it.